**Q: I've built chatbots for Spanish-speaking markets before, so I'm guessing Vambe had to run a separate model for each country. True?**

Not according to the Claude Platform case study on Vambe, the Chilean conversational AI startup. It notes that Spanish varies significantly between Mexico, Colombia, Argentina and Chile, with different slang and different ways of asking the same question. Even so, it reports that Claude maintained conversation quality across those regions without requiring separate models or extensive fine-tuning. Regional language variation had been one of Vambe's problems with previous AI models. The language result is not attributed to one specific Claude version; the models the case study mentions in Vambe's story are Sonnet 3.5 and Claude Opus 4.5.